Two administrators at different companies compare notes. Grace, on an Enterprise plan, mentions a version picker for Claude in Slack; Ben, on a Team plan, can't find it anywhere.

They are discussing `Claude Tag version`, a setting in Claude Tag, which is Claude working in a team's Slack channels. It lives on the Advanced tab of a scope's page, where a scope is the Slack root, a workspace or a channel. The value `New` is offered there, and workspaces and channels also offer `Inherit`, which uses the parent scope's value. Legacy, the earlier Claude in Slack, is no longer something a scope can be switched to.

Ben's console isn't broken. Team organizations that have one single switch on the Slack page, `Enable Claude Tag in Slack`, don't get the version setting.